**Which setting makes citations narrower?**

*I've enabled citations on my `search_result` blocks in the Messages API and expected a precision option next to `enabled`.*

Precision comes from how you divide the content, and `enabled` simply switches citations on or off. The smallest unit Claude can cite is one text block in the result's `content` array, so smaller blocks produce tighter citations, and one big block comes back in full every time.

```json
{
  "type": "search_result",
  "source": "kb://article-88",
  "title": "Shipping FAQ",
  "content": [
    {"type": "text", "text": "Orders ship within two days."},
    {"type": "text", "text": "Returns are accepted for 30 days."}
  ],
  "citations": {"enabled": true}
}
```

A citation of just the returns line has `start_block_index` 1 and `end_block_index` 2.